Claude Desktop supplies policy to Claude Code, its egress allowlist being one example. Claude Code can stop applying that policy when a device receives its first admin source of settings. Keeping the policy in force requires letting the embedding host add policy. Watch for this when the first admin source is added to deploy `disableDesktopLocalSessions`, the managed setting that disables on-device Code sessions in the desktop app.